# Worked example: a GitLab branch from first push to review

Priya's team hosts its code on GitLab and uses a Claude Code self-hosted runner. Three improvements in Claude Code 2.1.257 (September 1, 2026) touch her workflow.

**Preparing the runner.** She starts it with git configuration enabled:

```
claude self-hosted-runner --configure-git
```

The release extended this flag to turn on git push negotiation too. The runner's clone is stale, and a new branch is about to be pushed for the first time. With negotiation enabled, that push uploads only the new commits. Without it, the whole tree would have gone up.

**Trying a second approach.** In a long conversation about the branch, Priya wants an alternative explored in parallel, so she types `/fork`. This creates a new background session, and since 2.1.257 that session retains the original conversation's prompt cache. The worktree briefing for the fork is delivered as a message, so the system prompt does not change.

**Getting review findings onto the merge request.** Once the merge request is open, she has Claude Code review it and post what it finds:

```
/code-review --comment
```

Before this version, a GitLab merge request was reported as an unsupported target. The release made the command post its findings there, using `glab mr note`.

In order, Priya used `--configure-git` for a smaller first push, `/fork` for a background session with its cache intact, and `--comment` for review notes that appear on GitLab.